A core facility bioinformatician has tentative cell labels from gene markers, and a collaborator asks whether the antibody measurements agree. He needs a per-cluster summary of the surface markers.

In Anthropic's Bio-Research plugin, the scvi-tools skill's totalVI reference handles the protein side of CITE-seq annotation this way. For every protein whose name contains CD3, CD4, CD8, CD19 or CD14, it averages the denoised values in `adata.obsm["protein_denoised"]` (totalVI's background-removed protein expression) within each Leiden cluster:

```python
for i, protein in enumerate(adata.uns["protein_names"]):
    if any(m in protein for m in ['CD3', 'CD4', 'CD8', 'CD19', 'CD14']):
        print(f"{protein}: cluster means")
        for cluster in adata.obs['leiden'].unique():
            mask = adata.obs['leiden'] == cluster
            mean_expr = adata.obsm["protein_denoised"][mask, i].mean()
            print(f"  Cluster {cluster}: {mean_expr:.2f}")
```

The test matches substrings, so any name containing one of those markers is included. Each mean prints to two decimals.